Priya is moving to a new laptop and searches her old disk for the folder where Claude Code stores processed context, hoping to copy it over and keep her replies fast.

She will not find one for the prompt cache. Caching happens server-side, in whichever infrastructure serves the model, and the location depends on how she authenticates:

- With an API key, a Claude subscription or Claude Platform on AWS, the cache lives in Anthropic's infrastructure, accessed through the Claude API.
- With Amazon Bedrock or Google Cloud's Agent Platform, it lives in the cloud provider's serving infrastructure.

Microsoft Foundry depends on the deployment's hosting option, and a custom `ANTHROPIC_BASE_URL` or LLM gateway puts the cache wherever requests are forwarded. In every case, entries expire after a period of inactivity, so the cache is not a lasting store to migrate.